**Redeploying keeps all records, so sessions are safe if we go back to self-hosted Claude Managed Agents 0.16.x. Correct?**

Not correct for that release. A redeploy, where you start the old release on the migrated database, does keep every database record. Sessions are another matter. When the release you redeploy is 0.16.x or earlier, sessions that were served by the new release can fail or end once the rollback is done. Those sessions can also lose their `/workspace` files. So the promise of keeping every record describes the effect on your database, and it doesn't guarantee that those sessions keep working or that their workspace files survive.